A junior developer, Ayumi, once raised the allowed token lifetime for her team's trusted identity provider to two hours. She later deleted that line from the Terraform file, expecting the one-hour default to return, and is puzzled that nothing changed.

This is how the `anthropic_federation_issuer` resource behaves in the Anthropic Terraform provider (public beta). Removing any of three optional arguments from the configuration keeps the current value:

- `check_jti`, which controls single-use enforcement (replay protection) for tokens with a `jti` claim
- `jwks`, which sets how signing keys are obtained
- `max_jwt_lifetime_seconds`, the maximum spread from `iat` to `exp`

Deleting the line therefore left the issuer at 7200 seconds. To get back to one hour, she writes the value into the resource and applies it:

```terraform
max_jwt_lifetime_seconds = 3600
```